An identity provider's metadata and tokens often carry an internal identifier such as `https://sso.example.corp:8443`, which only the company network can reach. That causes no trouble when an MCP tunnel connector in Claude Enterprise stores its OAuth values in a connector setting, since Claude validates with this identifier and never connects to it. Enter the `https://` identifier in the **Issuer** field of the Tunnel OAuth configuration.